A user's yes does not open NetSuite, Infor M3, SharePoint, Outlook, Teams, Slack or Fusion to writes from Claude for Manufacturing skills. What permits a write is a path explicitly granted by a `custom-connector` engagement. With Infor M3 the limit is concrete: calls stay within the read table found in `erp-connectors.md`. The plugin's `approval-gates.md` file refers to this rule as the write guard and lists it among the things that approval gates do not change.